**Four signs that the API should do the retry**

Inside a museum kiosk, a small script posts visitors' history questions to Claude over plain HTTP. Its maintainer visits rarely and has no wish to edit a hard-coded table of backup models each time the lineup changes.

Server-side fallback, a Messages API beta on Claude Platform, reruns a refused request on another model in the same call. It fits when a developer:

- wants one request to produce an answer even if the first model declines;
- prefers not to keep a fallback model list current;
- has tested a particular model and wants it to take over;
- calls the API over HTTP or from a language with no SDK.

The kiosk matches three of these. On a supported model such as `claude-opus-5-6`, it sets `fallbacks` to `"default"`, which selects the model Anthropic recommends for the refusal's category, and sends the `server-side-fallback-2026-07-01` beta each time.